**Could someone show me a real-looking "not enough permissions" response from an MCP server? I learn better from samples.**

Suppose that a client's token doesn't allow writing files and the client attempts a write. Under the Model Context Protocol (MCP) authorization specification, version 2026-07-28, the server's reply can look like this:

```http
HTTP/1.1 403 Forbidden
WWW-Authenticate: Bearer error="insufficient_scope",
                         scope="files:write",
                         resource_metadata="https://mcp.example.com/.well-known/oauth-protected-resource",
                         error_description="File write permission required for this operation"
```

The status is 403 because the problem is missing permission. `scope` tells the client that it needs `files:write`, `resource_metadata` points to the server's Protected Resource Metadata document, and `error_description`, which is optional, explains the failure in plain words.